The canva-creator skill, part of Anthropic's small-business plugin, asks Claude to keep social captions at a channel-appropriate length during its copy-drafting stage. It gives three figures: Instagram captions run up to 2,200 characters, Facebook captions up to 500 characters, and X captions up to 280 characters. The Facebook figure is marked as a recommendation.